The founder of a two-person bakery is launching an ordering site. He still needs a web address, he has to point it at the right server, and his last attempt to publish the app failed for reasons he can't see.

Claude can help with each step through the Hostinger Connector plugin in Claude Code, whose abilities go beyond deployments. It can search and register domains. It can edit DNS records, the entries that tell the internet where a domain leads, along with DNS snapshots. It can also check build logs, which is where he would look into the failed build. A DNS change is requested in plain words, as in the plugin listing's example "create an A record pointing example.com to 1.2.3.4".